**hCaptcha in the Claude sign-in flow**

hCaptcha provides a browser check that loads during sign-in to Claude Console and claude.ai. If the check is blocked, sign-in can fail. hCaptcha is one example of the outside hosts these two products load resources from, which Anthropic's inbound IP addresses (the ranges a network connects to for Claude services) don't include. A network that limits outgoing traffic lets the check load by also allowing these hosts:

```text
hcaptcha.com
*.hcaptcha.com
```